# Questions and answers: identity, registry and authorization in MCP security work

**Who in the Model Context Protocol (MCP) community works on proving that a server is genuine?**
The Security Interest Group (Security IG) has server identity, attestation and admission in scope. It addresses requirements for confirming a server's claims about itself before a client dispatches to it. Signed assertions and trust roots are included, and so is the boundary separating protocol-level from registry-level verification.

**Does that make the Security IG responsible for the hosted MCP Registry?**
No. The Registry Working Group (Registry WG) runs and secures that service, and the Security IG's contribution is threat input on provenance and publishing. The subjects do intersect: server identity, provenance and discovery metadata, handled in the Server Card WG and Registry WG, touch the Security IG's admission and supply-chain interests.

**Are OAuth questions handled by the Security IG?**
Authorization protocol mechanics are outside its scope. The Authorization Interest Group and the Working Groups spawned from it own OAuth flows, scopes, client registration and token handling.

**Is any authorization topic shared?**
Three sit at the border between the two groups: token confusion, audience mismatch and SSRF (server-side request forgery) in metadata discovery.

**Where does written MCP security guidance come from?**
Entries in the MCP Security Best Practices guidance are authored and reviewed by the Security IG. For MCP-specific content, the group also liaises with external bodies such as OWASP GenAI and CoSAI.